# Adding and withdrawing tools while async calls are running

Mid-conversation tool changes, a beta feature of the Claude Messages API, let a conversation gain a tool through a `tool_addition` block and lose one through a `tool_removal` block. They combine with async tools, where a call can first receive a running result (it is still in progress) and then receive a late result in a later request.

A custom tool that enters the conversation through `tool_addition` can have async calls. Withdrawal doesn't close the calls already made: after a `tool_removal` block withdraws a tool, a call to it still accepts late results. Suppose Claude started a report-building call and the application then withdrew the report tool. The application can still deliver the finished report as a late result.

This makes `tool_removal` the way to stop Claude from calling a custom tool. The definition stays where it is, and the block withdraws the tool. A model that lacks mid-conversation tool changes needs another approach. There, the application answers each further call to the tool with a `failed` result that says the tool is no longer available.

One tool has an availability rule of its own. The wait tool, which Claude calls to wait on running work, must be available after the last message of any request that contains a running result or a late result. If it isn't, the request returns a 400 error. In the report example, the report tool can be withdrawn before the late result is sent, but the wait tool has to be available at the end of the request that delivers it.